**Q: The toolset examples I've seen for Claude's MCP connector are full of nested config. How much of that is actually mandatory?**

Just two strings. An `mcp_toolset`, which goes in the `tools` array of a Messages API request using the beta MCP connector, needs `type` set to the literal value `mcp_toolset`, and `mcp_server_name` naming a server from your `mcp_servers` array. The nested `default_config` and `configs` objects can be left out:

```json
{
  "type": "mcp_toolset",
  "mcp_server_name": "google-calendar-mcp"
}
```

Be aware of what that minimal form does. The `enabled` option defaults to `true`, so this toolset switches on every tool the server provides. Add configuration only when you want to narrow or adjust that set.